**The tunnel client's shutdown behavior in Claude Enterprise**

The tunnel client is the component of a Claude Enterprise MCP tunnel that runs as the `tunnel-client` service on Docker Compose. When it is stopping, as happens while a change is applied, it does two things. It takes no new requests, and it gives the calls that are still open up to 60 seconds to end. On Docker Compose, `docker compose stop tunnel-client` is the command that stops it.